A failure partway through generating a clinical trial protocol leaves the decision with the user, who is asked to choose between retrying and exiting. The current state is saved as well, which preserves the ability to resume the run afterward. Both instructions to Claude come from the error handling in the Full Workflow Logic of the clinical-trial-protocol-skill, found in Anthropic's anthropics/life-sciences repository.